**`trajectory/scores.tsv`**

`trajectory/scores.tsv` is a file written during report generation in the claude-api skill's eval hill-climbing workflow (`/claude-api hillclimb`), the loop that improves a Claude app against a fixed eval. It is produced in addition to the HTML report. The full viewer, `build-report.mjs`, writes it, and so does the lite builder, `build-report-lite.mjs`, so its presence does not depend on which of the two scripts ran.